**Ruby: which gems and which methods for passing MCP tools, prompts and resources to Claude?**

You need two gems, `anthropic` and the official `mcp` gem, which the Anthropic Ruby SDK's client-side MCP helpers rely on:

```bash
bundle add anthropic mcp
```

With your own Model Context Protocol (MCP) client connected, four methods under `Anthropic::Mcp` do the conversion. `Anthropic::Mcp.tools(tools, mcp_client)` turns MCP tools into Claude API tools for the SDK's tool runner. `Anthropic::Mcp.message(message)` converts a prompt message to Claude API message format. `Anthropic::Mcp.resource_to_contents(resource)` converts a resource to message content, and `Anthropic::Mcp.resource_to_files(resource)` converts it for file upload. Both resource method names end in a plural.